**Do startup variables reach PowerShell?**

Henrik administers Windows machines, and Claude runs PowerShell commands in his Claude Code sessions. A Bash startup hook sets variables, and he wants to know whether PowerShell sees them.

From Claude Code v2.1.296, it can. Hooks persist variables by writing to the file named in `CLAUDE_ENV_FILE`. PowerShell never runs that file; Claude Code reads the assignments and copies them into the PowerShell command's environment.

The copy happens only when every line is blank, a `#` comment, or a plain assignment such as `export DEBUG_LOG=true`. The check covers what every hook in the session wrote, plus any script that `CLAUDE_ENV_FILE` was set to before launch.

Two exceptions affect Henrik. A sandboxed PowerShell command receives none of the variables. On Windows, PowerShell commands also skip any variable whose value contains `/` or `\`, since Git Bash and Windows write paths differently.